**Q: Sessions keep appearing under the name of someone who no longer works here. How do I shut that off for good on self-hosted Claude Managed Agents?**

Those sessions probably come from the person's scheduled deployments, which keep starting sessions in their creator's name after the person leaves or loses their role. As an administrator:

1. Look up the person's subject in your identity provider. It's their `sub` claim, unless you set `subject_claim` to a different claim.
2. List scheduled deployments with the percent-encoded subject in `created_by_ids[]`, sending both the `managed-agents-2026-04-01` and `self-hosted-2026-12-01` betas. Without both, you get everyone's deployments.
3. Confirm that every result names that person as its creator.
4. Archive each of them, which stops the runs permanently.